A board-game publisher's job re-sends the rules-lookup plugin whenever the server reports an error, assuming a failed request leaves nothing behind. The Claude Enterprise Plugins API makes no such promise for `POST /v1/organizations/plugins/{plugin_id}/versions`.

A `503` with the error code `registration_pending` means the version was saved, but its registration did not finish. Any other `5xx` leaves the outcome open: the version may or may not have been stored.

Finding out afterward depends on a value captured beforehand, the plugin's `latest_version_id`, which identifies its newest version. With the Python SDK, the job reads it ahead of the upload:

```python
import anthropic

client = anthropic.Anthropic()

plugin = client.organization.plugins.retrieve("plugin_01Hq3vX8kZcN2mB7pR4tY9wL")
latest_before_upload = plugin.latest_version_id
```

Reading the plugin uses the `read:plugins` scope, and uploading uses `write:plugins`.